Three spare models are listed behind the main one in an auction house's cataloging agent. After the developer lets slow appraisal lookups reply "working on it" and finish later, the Claude Messages API returns a 400 `invalid_request_error` containing `uses async tools, which that model does not support`. The main model and two of the spares handle the feature, so the failure looks odd.

The check covers the `fallbacks` list, and one unsupported entry is enough. A request uses async tools if it has the wait tool, a running result (`status: "running"`) or a late result. Such a request is rejected before Claude is called when any fallback model lacks support.

Go through `fallbacks` entry by entry. Delete each model that doesn't support async tools, or replace it with one that does. If no model remains in the list, leave the `fallbacks` field out of the request.